A litigation partner has a client call in an hour, and the client wants numbers: the odds of winning a pending motion, the deadline for the next filing, and the judge's track record in similar disputes.

None of these belongs in the CoCounsel Legal plugin for Claude, which brings Westlaw Deep Research to CoCounsel Legal subscribers. Its README lists each type of request as one not to use the plugin for:

- analytics requests, such as "How often has Justice Scalia ruled in favor of...?"
- calculations, such as "What is the last possible filing date if...?"
- outcome predictions, such as "How likely is plaintiff to prevail on summary judgment?"
- information about specific judges, attorneys or parties

What the partner can ask the plugin is the governing standard for the issue in her jurisdiction, or what authority supports or challenges her client's position.